**Does everything in a skill get loaded into Claude's context at once?**

No. The skill-development skill in Anthropic's plugin-dev toolkit describes progressive disclosure, a three-level loading system that skills use to manage context efficiently. Level one is the metadata, meaning the name and description, which runs to about 100 words and is always in context. Level two is the body of `SKILL.md`, under 5k words, which loads when the skill triggers. Level three is the bundled resources, which load as Claude needs them. That last level is described as unlimited, because scripts can be executed without being read into the context window.